`clean_gone` is a command in the commit-commands plugin, which lives in the GitHub repository anthropics/claude-plugins-official. Its definition is the file `plugins/commit-commands/commands/clean_gone.md`. The command cleans up every git branch marked as [gone], a status that means the branch has been deleted on the remote but still exists locally. The cleanup also removes any worktrees associated with those branches.